# The Life of a Comp Analysis, Stage by Stage

The comps-analysis skill in Anthropic's financial-services GitHub repository sets out how Claude should produce a comparable company analysis, a spreadsheet that benchmarks peer companies against one another. Its guidance can be read as a sequence.

**Stage 1: Picking the peer group.** The governing principle is "comparability is king." When a company fits poorly, the skill prefers to exclude it over forcing a bad comp into the set.

**Stage 2: Entering data.** Any number typed in by hand is a hard-coded input, and each such cell must carry a comment. That comment either cites the exact data source or lays out a clear assumption with an explanation. Where relevant, hyperlinks are added to material such as SEC EDGAR filings, Bloomberg pages and research reports.

**Stage 3: Checking before delivery.** The output checklist returns to the peer group with its first two items. One confirms that all the companies are truly comparable, and the other that the data covers consistent time periods.

**Stage 4: Reviewing after completion.** The skill poses five questions, quoted here:

1. "Did the statistics reveal unexpected insights?"
2. "Were there any data gaps that limited analysis?"
3. "Did stakeholders ask for metrics you didn't include?"
4. "How long did it take vs. how long should it take?"
5. "What would make this more useful next time?"

**Stage 5: Preparing the next round.** According to the skill, the strongest comp analyses change with every iteration. It recommends keeping templates, taking lessons from feedback, and adjusting the structure to match what decision-makers really use.